A developer is building a furniture store's support bot on the Claude Messages API. Every request repeats the same return policy, tool definitions and sample replies, scattered between customer questions, and the bill shows that text being processed in full each time.

Prompt caching fits, because it lets the API resume from a prefix (the opening stretch of a prompt) that it has already processed. With explicit breakpoints, the layout has two steps. First, move the static material to the start of the prompt: tool definitions, system instructions, context and examples. Second, put the `cache_control` parameter on the block where the reusable material ends.

```json
{
  "model": "claude-opus-5-6",
  "max_tokens": 1024,
  "system": [
    {
      "type": "text",
      "text": "<return policy and sample replies>",
      "cache_control": { "type": "ephemeral" }
    }
  ],
  "messages": [{ "role": "user", "content": "Can I return an assembled desk?" }]
}
```

The customer's question follows the marker. The prefix must also reach the model's minimum cacheable length, 512 tokens for Claude Opus 5.6 on the Claude API.